Teammates shown in split panes start without Code Mode in Claude Code, while teammates in the in-process display mode, which is the default, do run with it. This difference matters to anyone combining agent teams with Code Mode, the experimental feature that has Claude make tool calls through JavaScript. The combination also raises the minimum version from the base v2.1.323 to v2.1.326.